**Q: My understanding is that the WiX Stores Sales & CRO - Automations.app plugin for Claude only audits a store and doesn't help with the follow-up work. Is that right?**

No, its Claude marketplace listing describes more than the audit. Besides checking a Wix Stores URL for what is costing sales, the plugin can draft abandoned-cart and post-purchase flows for Wix Automations, measure popup lift, and plan Wix Bookings cross-sells. Note the verbs that the listing uses: the flows are drafted and the cross-sells are planned. Two of the plugin's named skills match this work. `wix-stores-email-automations` plans email flows, and `wix-stores-bookings-cross-sell` designs an opt-in cross-sell for businesses that use both Wix Stores and Wix Bookings.